**Getting the CLI's token into an SDK script**

*`ant` has my `admin` profile logged in with `org:admin`. Which command spits out the token, and do I log in again when it dies?*

`ant auth print-credentials --profile admin --access-token` prints that profile's access token. Capture it in the variable that the Anthropic SDKs and CLI read for bearer tokens:

```bash
export ANTHROPIC_AUTH_TOKEN=$(ant auth print-credentials --profile admin --access-token)
```

The token is short-lived. When an Admin API request returns 401, run the same export line again. Two variables should be unset in that shell: `ANTHROPIC_API_KEY`, because the SDK and CLI use the API key when both are set, and `ANTHROPIC_BASE_URL`, because a proxy or gateway named there would receive the token.